Two developers compare screens during a pairing session. Priya sees an entry in her Claude Code command list that Tom doesn't have, and Tom is about to reinstall because he assumes his setup is broken.

A difference like this can be normal. In Claude Code, typing `/` opens the menu of commands, but not every built-in command is visible to every user, because some depend on the platform or the plan. If Priya and Tom run on different platforms or have different plans, their menus may not match.

There is a second reason a command can be missing from the list. A few available commands are hidden from the `/` menu by design, and they run when their full name is typed. Before reinstalling, Tom can type the complete command name and check whether his platform or plan differs from Priya's.